# Design note: should a Claude Code gateway implement token counting?

**Question.** An LLM gateway relays Claude Code's requests to a model provider. Does it need a token-counting endpoint?

**Short answer.** No. In each of the three API formats that Claude Code speaks to gateways, token counting is optional:

| Format | Optional token-counting endpoint |
| :- | :- |
| Anthropic Messages | `/v1/messages/count_tokens` |
| Amazon Bedrock InvokeModel | `/model/{model}/count-tokens` |
| Google Cloud's Agent Platform rawPredict | `count-tokens:rawPredict` |

**Effect of leaving it out.** When the gateway doesn't provide the endpoint, Claude Code works out how much context is in use from character counts instead.

**Exception with a cost.** The Claude apps gateway, which is Anthropic's self-hosted gateway, has a special case. If token counting there returns a `501`, Claude Code can obtain the count another way: it sends a model request, and that request is billed. Two kinds of session send the billed request:

* sessions that signed in through `/login`
* Claude Desktop sessions, provided the gateway policy has `code` settings

An operator of a Claude apps gateway should therefore not assume that a `501` from token counting is free of cost in those sessions.

**Where to check the endpoints.** A Claude apps gateway describes itself. Sending it `GET /protocol` returns its endpoint reference, which covers the sign-in, inference, managed settings, model discovery, and telemetry endpoints of that gateway.